**I mostly live in spreadsheets, decks and task lists. Which tools in the Ambiguous plugin for Claude touch those?**

The tool list on the Ambiguous page in the Claude marketplace includes entries for all three. For spreadsheets there are `add_sheet_column`, `add_sheet_rows`, `add_sheet_tab` and `add_conditional_format`. Slides are covered by `add_slide`. On the task side, the list has `add_task_attachment` and `add_task_comment_reaction`. These seven names are part of a longer list of tools for the plugin. Ambiguous itself is a workspace of 17 productivity apps, Sheets among them, which its listing describes as built for human-AI collaboration.